A schema that looks modest can compile into something far bigger than expected in Claude structured outputs. Features such as nested objects, union types, optional parameters, and tool count interact, and the compiled result can grow out of proportion. Passing the explicit check, which allows up to 256 tools with `strict: true`, does not rule this out. A very large compiled result might run into the API's final limit, a compilation timeout of 180 seconds. Claude 5.5 and earlier models have some different limits.